Notebook Check is a Claude-powered AI assistant in Benchling, the R&D platform for biotech. It automates the initial review of scientific documentation, identifying errors and missing data before human reviewers see it. Its aim is better data quality and experiment reproducibility. Anthropic's Benchling case study reported that over 100 organizations used the feature to speed up reviews and catch mistakes that might otherwise go unnoticed.